`client.Messages.Batches.List()`, like other `.List()` methods in the Anthropic Go SDK, retrieves a single page from a paginated Claude API endpoint. The page's items sit in `page.Data`, and the helper `page.GetNextPage()` fetches the following page. Looping while `page` is not `nil` covers the list, and `err` is examined after the loop ends.

```go
page, err := client.Messages.Batches.List(context.TODO(), anthropic.MessageBatchListParams{
	Limit: anthropic.Int(20),
})
for page != nil {
	for _, batch := range page.Data {
		fmt.Println(batch.ID)
	}
	page, err = page.GetNextPage()
}
if err != nil {
	panic(err.Error())
}
```